A visual diff, a perf budget or an i18n check could be added to the todo app from phase 3 of Anthropic's "How We Claude Code" workshop without editing any component. The work consists of writing one new file and registering it. What makes this possible is the pluggable verifier design of the app, Verifiable React in anthropics/cwc-workshops, where verifiers are kept independent of components.